Shop owners upload product photos to an e-commerce plugin, and Claude assigns each one a category from a fixed list. No one types instructions. The plugin maker holds the key and safety-data storage and dreads vetting thousands of merchants individually.

If Anthropic's test for promptable offerings confirms that end users can't send open-ended prompts and get open-ended output, the plugin is non-promptable. For Enterprise Frontier Safeguards (EFS), the beta on select models that keeps encrypted prompts and responses in a bucket held by the vendor or customer, that answer simplifies things. On Claude Platform, a non-promptable offering whose vendor holds the key and bucket needs no customer eligibility check. The maker uses one user profile, the API record that identifies an application's requests, for the whole plugin.

A cloud platform changes this. There, including on Claude Platform on AWS, the maker must ask its account team first.